Kwame, a mobile developer, asks Claude Code two questions in one afternoon. The first is which file defines the login screen's colors. The second is how authentication flows through the entire app. He wonders whether Claude digs equally deep for both.

It doesn't have to. Questions that involve searching or understanding a codebase without changing it go to Explore, Claude Code's built-in subagent for code search and codebase exploration. When Claude invokes Explore, it specifies one of three thoroughness levels:

* **quick**, for targeted lookups
* **medium**, for balanced exploration
* **very thorough**, for comprehensive analysis

Kwame's color question is a targeted lookup, the kind of task that quick describes. Tracing authentication across the app is comprehensive analysis, which matches very thorough. At any level, Explore keeps its search results out of his main conversation context.